**Q: My parser grabs the first content block and reads the JSON fields in schema order. It has worked so far. Anything fragile about that?**

Both habits are fragile with structured outputs, the Claude API feature that holds a reply to a JSON schema. A safer routine has three steps.

First, check `stop_reason` before parsing anything. On Claude Opus 5.6 and Claude Sonnet 5.6, for example, `schema_enforcement_failed` can come with empty or cut-short content. Second, when the value is `end_turn`, take the JSON from the last `text` block. Third, look values up by key, because their order can vary. If your schema has `name` and `email`, fetch each by its key and make no assumption that `name` comes first.